# How to Handle Zoom Meeting SDK Authentication Events on Windows

These steps follow the `AuthServiceEventListener` template from the Windows Meeting SDK reference in the partner-built Zoom plugin for Claude (Anthropic's knowledge-work-plugins repository). The listener is a C++ class that reacts to authentication and login events.

**Step 1: Pass in a completion function.** The constructor takes a function pointer of the form `void (*onComplete)()` and saves it as `onAuthComplete`.

**Step 2: Branch on the result.** `onAuthenticationReturn` receives an `AuthResult` code. Only the success branch calls the stored function, and it checks for null first.

```cpp
void AuthServiceEventListener::onAuthenticationReturn(AuthResult ret) {
    switch (ret) {
    case AUTHRET_SUCCESS:
        std::cout << "Authentication successful" << std::endl;
        if (onAuthComplete) onAuthComplete();
        break;
    case AUTHRET_KEYORSECRETEMPTY:
        std::cerr << "SDK Key or Secret is empty" << std::endl;
        break;
    case AUTHRET_JWTTOKENWRONG:
        std::cerr << "JWT token is invalid" << std::endl;
        break;
    case AUTHRET_OVERTIME:
        std::cerr << "Authentication timeout" << std::endl;
        break;
    default:
        std::cerr << "Authentication failed: " << ret << std::endl;
    }
}
```

**Step 3: Tell the failures apart.** Three codes get their own message. `AUTHRET_KEYORSECRETEMPTY` indicates an empty SDK Key or Secret, `AUTHRET_JWTTOKENWRONG` an invalid JWT token, and `AUTHRET_OVERTIME` a timeout. Every remaining code falls to the default branch, which logs a generic failure along with the code.

**Step 4: Implement the other four methods.** `onLoginReturnWithReason(LOGINSTATUS ret, IAccountInfo* info, LoginFailReason reason)` has a body containing only the comment `// Handle login status`. `onLogout()` prints "Logged out", and `onZoomIdentityExpired()` prints "Zoom identity expired". The similarly named `onZoomAuthIdentityExpired()` is the one whose message says that the app must authenticate again: "Zoom auth identity expired - need to re-authenticate".